To record what judge setup cost, the Claude Code Migration Kit tracks six columns: step, timestamp, wall-clock minutes, tokens, subagents and model. A sample row in the required format looks like this:

```
3	2026-06-11T14:02Z	21	2035336	35	claude-sonnet-4-6
```

Fields are separated by tabs and carry no `key=` prefix, and a value that isn't available is written as `unknown`. `prompts/00b-judge-setup.md` has Claude append a single such line to `migration/cost-log.tsv`, first creating the file, when it doesn't exist, with the header `step\ttimestamp\twall_clock_min\ttokens\tsubagents\tmodel`.